**Which headers does List Tunnel Certificates accept?**

*I saw `anthropic-beta` marked optional among the headers for listing tunnel certificates in the Claude API, so I planned to drop it. What headers does this call take, and can I skip that one?*

Keep it. Although `anthropic-beta` is typed as an optional array of `AnthropicBeta` values, the Tunnels API is in research preview and requires `mcp-tunnels-2026-06-22` among them, sent as `anthropic-beta: mcp-tunnels-2026-06-22`.

`GET /v1/tunnels/{tunnel_id}/certificates` accepts two other headers: `anthropic-version`, a string such as `2026-10-21`, and the optional `anthropic-workspace-id`, also a string. As a research preview, the Tunnels API may change without a deprecation period.